Kenji sells printed T-shirts through his GoDaddy store and is preparing a spring range. He has several new designs to enter, each in multiple sizes with its own price. He also wants to group the designs together and record a new stockroom. He would like to see which of these things he can create from chat.

The GoDaddy plugin for Claude includes seven tools for creating store items:

- `create_store_collection`
- `create_store_location`
- `create_store_product`
- `create_store_products`
- `create_store_variant`
- `create_store_variants`
- `create_store_variant_price`

The names cover collections, locations, products, variants and variant prices. Products and variants each appear in a singular and a plural form. Kenji is already a GoDaddy customer, and the plugin's listing says that existing customers can manage an existing storefront with it.